`BetaAnalyticsPluginClaudeCodeMetrics` and `BetaAnalyticsPluginCoworkMetrics` are objects in the Claude platform's beta organization Analytics API, each covering a single plugin on a given day. Both have a field called `distinct_session_plugin_used_count`. In the first it is the number of distinct Claude Code sessions in which the plugin was invoked; in the second, the number of distinct Cowork sessions. The field is null on aggregated rows where a distinct count cannot be computed.

```
distinct_session_plugin_used_count: number or null
```